**What a reference needs for spatial deconvolution**

More than 1000 shared genes is the target overlap between a reference dataset (`adata_ref`) and spatial data (`adata_spatial`) when deconvolution gives weak results. Beyond gene overlap, the reference ought to match the tissue and include all the cell types that the spatial data is expected to hold, and `adata_ref.obs['cell_type'].value_counts()` shows what it actually contains. These requirements are set out in the troubleshooting guide of the scvi-tools skill in Anthropic's Bio-Research plugin (anthropics/knowledge-work-plugins), under the DestVI model.